**Removing a Claude Code project's stored conversation data**

Clearing out what Claude Code has stored for a project can take two steps. Pasted images and pasted large text are otherwise deleted only when the retention sweep removes them by age; to get rid of them sooner, delete each session's `images/` folder under Claude Code's temp directory along with `~/.claude/paste-cache/`. The project's transcripts, prompt history, and related state are handled by a shell command that does not remove those pasted items, `claude purge`.